Claude Desktop on third-party (3P) can switch models on its own in version 20.10192.0 or later. It does so when the model in use is overloaded, when it fails, or when it has left the configured model list. The replacement is another model from that same list, and the work continues there. Claude Desktop doesn't ask the user for confirmation first. Which kinds of work switch depends on the cause: overloads and failures affect scheduled task runs and work in projects that have a project chat.